The clear action on the Security posture page in claude.ai removes an attestation and deletes the comment saved with it. That deletion cannot be undone, and it happens no matter which member performs the clear. Owners, Primary owners, and members whose custom role has **Owner access** can clear attestations, as can members whose custom role has **Can manage** in the **Security posture** row of its **Admin permissions** tab. A member with only **Can view** cannot clear anything.